A nonprofit's volunteer programmer wants live text from the group's Zoom webinars, and the organization already uses AssemblyAI. She needs to know how to start a streaming transcriber that matches the sound Zoom sends.

The AssemblyAI example in the RTMS skill of the partner-built Zoom plugin for Claude imports `AssemblyAI` from the `assemblyai` package and passes it the key from `ASSEMBLYAI_API_KEY`. It then creates a real-time transcriber and connects it:

```javascript
import { AssemblyAI } from "assemblyai";

const aai = new AssemblyAI({ apiKey: process.env.ASSEMBLYAI_API_KEY });

const transcriber = aai.realtime.createService({
  sampleRate: 16000,
});

transcriber.connect();
```

The `sampleRate: 16000` value lines up with the RTMS side, where the `@zoom/rtms` client is set with `sampleRate: 1`, the code for 16kHz. The example creates and connects the transcriber inside the webhook handler, after the start-event check and before `client.join(payload)`.